Before she lets an assistant pay for anything, a bookkeeper named Helen wants to know exactly which of her card and bank details it will be able to view.

For Shop Pay, Shopify's wallet, connected to Claude Duet, the list is specific. For her saved payment methods, Claude Duet can see the card type, the last four digits of the card or bank account, the nickname, and the expiration date. Her shipping addresses are visible to it as well. Claude isn't given her full credit card number (PAN) or her bank account number.

If Helen is comfortable with that, she connects inside Claude Duet, a research preview for Pro and Max plans in the US: she selects her avatar, selects the option to connect payments, chooses Shop Pay, signs in and approves access. Each purchase then uses a one-time card.